**We turned on per-developer sessions for Bedrock, but AWS still shows a session called `claude-apps-gateway`. Is something misconfigured?**

Probably not. When the Claude apps gateway has `session_name` set in an upstream's `assume_role` block, each developer's model requests are signed with their own assumed-role session. Two kinds of traffic still appear in AWS under the shared session `claude-apps-gateway`: token-counting calls, and the one-token request the gateway sends when it can't count tokens.

If every request shows under that name, check that `session_name` is really set to `email` or `sub`, since an `assume_role` block without it uses the `claude-apps-gateway` session for all requests. Per-developer sessions on Amazon Bedrock upstreams need a gateway running Claude Code v2.1.281 or later.